Attention's sales platform routes intelligence from conversations to other teams without relying on fixed keyword rules. Claude interprets the conversation, and the platform routes the result. Anthropic's case study gives two cases. When Claude detects a sentiment or keyword that signals churn risk, an alert goes to the Customer Success team. When a customer mentions a feature gap, the system extracts that snippet and sends it to the product team's tracking system.